To aim removal commands at the right Claude Enterprise MCP tunnel install, match them to how it was deployed, unless a step directs otherwise. With Docker Compose, work from that install's deployment directory. With Argo CD or `kubectl apply` (which covers Kustomize), fall back to the Helm instructions any time there are no tool-specific ones. Helm commands assume `values.yaml` and a default name, which you swap for your own if the install was named differently. That default name is `mcp-tunnel`.